**How the agent hears your reason for refusing a call**

When you refuse a tool call in Claude Managed Agents, which is in beta, nothing executes, and the agent is informed through a tool result that reports the rejection. Any explanation you wrote in `deny_message` is part of that result. Approved calls go ahead instead, and for an approved custom tool your own application must run it and send back the result. The session carries on once no blocking call remains unresolved. All of this follows from the `user.tool_confirmation` events you send.